Writers at a game studio check continuity against a lore library: character biographies in plain text files and world guides in PDF. All of it has been uploaded through the Files API, and the developer has started two code paths, assuming each format needs its own reference style.

A single path is enough. For citations on the Claude API, an uploaded text file and an uploaded PDF are referenced identically on the `document` block. In Python:

```python
{
    "type": "document",
    "source": {"type": "file", "file_id": file_id},
    "title": "Northern Kingdoms",
    "citations": {"enabled": True},
}
```

Here `file_id` is the `id` value that the upload returned, so the tool should store that value for each file. The formats differ only in the response: a biography is cited by character indices counted from 0, and a world guide by page numbers counted from 1.